A game studio runs a Go service and a Rust service that both receive notifications about agent sessions. An engineer has started hand-writing code to prove that each request came from Anthropic and to reject old ones.

The SDKs include that logic for Claude Managed Agents webhooks, which are in beta. Each delivery arrives with three headers: `webhook-id`, `webhook-timestamp` and `webhook-signature`. Every SDK except C# has a helper that checks the signature and parses the event in a single step. It is generally named `unwrap()`, but the studio's Go service calls `Unwrap()` and its Rust service calls `verify()`.

The helper reports an error in two cases: when the signature is invalid, and when the payload is more than 5 minutes old. Set `ANTHROPIC_WEBHOOK_SIGNING_KEY` to the `whsec_`-prefixed secret shown when the endpoint was created.